Learning Output Style is a Claude Code plugin that asks the user to write short pieces of code at decision points. When the plugin has Claude make such a request, Claude does two things for the user: it sets up the file context with function signatures, and it explains the trade-offs involved in the decision.